**What's the retry policy for 502, 503, 504 and 529 on the Compliance API?**

These four Claude Compliance API statuses are transient, so retry them with exponential backoff, lengthening the wait after each failed attempt. One check comes first: when the `x-should-retry` response header is `false`, do not retry.

Three categories are exceptions to the general policy. They are errors saying that local sessions (sessions running on users' machines) are temporarily unavailable, errors for a delete that was not run, and security posture errors. If your integration reads local sessions, performs deletes or calls the security posture endpoint, a single backoff rule for all four codes won't cover every case.